A cleanup script at a board game publisher marks a subsidiary as "deleted" whenever a lookup of its Claude settings comes back not found. This morning it marked all of them.

That inference is unsafe. The Compliance API's effective organization settings endpoint, `GET /v1/compliance/organizations/{org_uuid}/settings`, gives an identical 404 Not Found in four cases: the organization is unknown, the ID isn't a valid UUID, the organization sits outside the parent's tree, or the parent organization has no access to this endpoint. A 404 reveals nothing about whether the organization exists.

The developer removes the "deleted" rule and checks her IDs against the `uuid` values from `GET /v1/compliance/organizations`. Since every request fails, the last case deserves attention: this endpoint is enabled per parent organization, separately from the rest of the Compliance API. The step to take is contacting the company's Anthropic representative.